**SEP-2484 (Model Context Protocol)**

SEP-2484, titled "Require Conformance Tests for Standards Track SEPs to Reach Final Status", is a numbered proposal (SEP) for the Model Context Protocol (MCP). Paul Carleton authored it, its creation date is 2026-03-27, its type is Process, and its status is Final. The text is kept as a historical record of the design as accepted, and protocol changes made after finalization do not appear in it. Authoritative requirements are found in the current MCP specification and its changelog.